**Q: SharedArrayBuffer error in my Zoom Video SDK web app. Cause?**

Missing headers are the possible cause listed in the Video SDK troubleshooting reference of the Zoom plugin, a partner-built Claude plugin in the anthropics/knowledge-work-plugins repository. The solution it gives is to add COOP/COEP headers, meaning the Cross-Origin-Opener-Policy and Cross-Origin-Embedder-Policy headers. The reference covers all platforms, but it places the SharedArrayBuffer error in its table of web-specific issues. That table has two other entries with different causes: WebRTC issues, attributed to possible browser incompatibility, and performance issues, attributed to possibly having too many video streams.